**`Authorization: Bearer` in a ported cURL command**

`Authorization: Bearer` carries a Google access token on Claude Models on Google Cloud (Anthropic managed), taking over from the `x-api-key` header, which must not be sent. It is one of three edits that a Claude API cURL sample needs. The other two are replacing `https://api.anthropic.com` with the project-scoped base URL on `claude.googleapis.com`, and placing the workspace ID in that URL while dropping any `anthropic-workspace-id` header.